Anthropic's webinar "Claude for Business Development Representatives" describes an inbox workflow that Anthropic's business development team built with Claude Cowork. According to the webinar, the team took an inbox whose volume had grown from 50 emails a day to hundreds and turned it into one that drafts replies automatically. Each draft follows the rep's tone and format and is ready for the rep's sign-off.